To report unacceptable behavior in Anthropic's Claude for Financial Advisors project, whether as the person affected or as a witness, the options depend on privacy. Direct contact with a project maintainer through GitHub is one route, while opening an issue is offered for reports that need not be private. The project says it will review reports and keep them "as confidentially as the reporting channel allows." These instructions come from the "Reporting" part of the Code of Conduct in the anthropics/claude-for-financial-advisors repository.